# Field Reference: Organization and User Records in the Claude Compliance API

Two record types anchor the directory endpoints of the Claude Compliance API, and each has one field with a fixed vocabulary.

## Organization record

`GET https://api.anthropic.com/v1/compliance/organizations`, sent with the headers `x-api-key: $ANTHROPIC_COMPLIANCE_ACCESS_KEY` and `anthropic-version: 2026-10-21`, returns all organizations covered by the key. Records arrive in a `data` array in ascending `created_at` order, beside `has_more` and `next_page`.

```json
{
  "uuid": "5a1b2c3d-4e5f-6789-abcd-ef0123456789",
  "name": "Acme API",
  "created_at": "2025-07-15T14:30:00Z",
  "organization_type": "claude_platform"
}
```

`uuid` is the canonical identifier. It fills `{org_uuid}` in per-organization paths and equals `organization_uuid` on Activity Feed, chat, project, and session records, so the two fields can be joined directly.

| `organization_type` | Meaning |
| --- | --- |
| `claude_enterprise` | claude.ai organization on the Enterprise plan |
| `claude_team` | claude.ai organization on the Team plan |
| `claude_platform` | Claude Console organization |
| `null` | Any other kind, such as a claude.ai organization on another plan |

Anthropic can add values. Handle an unfamiliar one as though it were `null`.

## User record

The List organization users endpoint returns records of this shape:

```json
{
  "id": "user_01WxYzAbCdEfGhJkMnPqRsTu",
  "full_name": "Priya Sharma",
  "email": "priya@example.com",
  "organization_role": "admin",
  "created_at": "2025-06-01T10:00:00Z"
}
```

`organization_role` is the built-in membership level within the listed organization. Its nine values are `admin`, `billing`, `claude_code_user`, `developer`, `managed`, `membership_admin`, `owner`, `primary_owner`, and `user`. Custom role-based access control (RBAC) assignments form an independent axis and come from the List roles endpoint.